Liam organizes events for a community theater and keeps separate mailing groups for subscribers, donors and volunteers. People move between groups often, and he would like to make those changes by asking Claude.

The Bird plugin in the Claude marketplace lists a family of tools for audiences, the groups to which contacts are added. Five concern the audience itself: `audiences_create`, `audiences_get`, `audiences_list`, `audiences_update` and `audiences_delete`. Four concern membership: `audiences_add_contacts`, `audiences_list_contacts`, `audiences_remove_contact` and `audiences_remove_contacts`. The last two differ by one letter, with one name singular and the other plural.

After connecting Bird and signing in, Liam describes the change he wants, and Claude works with only the permissions his Bird account already holds. Bird says its tools are generated from its live API, so the list in his client is the current one.